An immunologist mapping open regions of chromatin in T cells finds that little of her signal falls inside the detected regions, and that the run detected very few regions at all.

These are two entries for nf-core ATAC-seq runs in the troubleshooting reference of the nextflow-development skill, part of the bio-research plugin in Anthropic's knowledge-work-plugins repository. A low FRiP score (fraction of reads in peaks) calls for checking library complexity in the `plotFingerprint/` output. The reference adds that a low score may indicate over-transposition, offering it as a possibility and not a certainty.

When few peaks are called, it gives two options. One, which it describes as lowering the threshold, is:

```bash
--macs_qvalue 0.1
```

The other is to use broad peaks in place of narrow ones:

```bash
--narrow_peak false
```